A podcast producer who records interviews over Zoom asks her developer to label each stretch of sound with the name of the guest speaking. He finds that the audio callback in the Zoom RTMS SDK, `onAudioData`, carries metadata with no speaker userId.

According to the RTMS troubleshooting guide in the partner-built Zoom plugin (Anthropic's knowledge-work-plugins repository), the cause is AUDIO_MIXED_STREAM, the mode in which all audio is combined. The guide gives two fixes. He can identify speakers through the active-speaker event:

```javascript
client.onActiveSpeakerEvent((timestamp, userId, userName) => {
  console.log(`Current speaker: ${userName}`);
});
```

Alternatively, he can switch to AUDIO_MULTI_STREAMS, which delivers a stream per participant:

```javascript
client.setAudioParams({
  dataOpt: 2  // Per-participant streams
});
```